Choir directors ask a sheet-music app's agent for a four-part piece in a given key. The search operation returns each score's full backend record, including shelf codes, import timestamps and a pointer like `r7x:0042` that means something only inside the database.

That search is a custom tool in Claude Managed Agents (beta, header `managed-agents-2026-04-01`), so the app's code decides what is returned. Bloated responses waste context and make it harder for Claude to extract what matters. Two changes fix the response. Keep only the fields that Claude needs to determine its next step. Identify each item with a semantic, stable identifier, such as a slug or a UUID, in place of an opaque internal reference:

```json
{"slug": "evening-hymn-satb", "title": "Evening Hymn", "key": "D major", "parts": 4}
```

The developer leaves shelf codes and timestamps in the database.